The Claude Code status line is the customizable bar at the bottom of the interface that displays what your configured script prints, and the scripting choice depends on the operating system. Bash scripts for it work on macOS and Linux. On Windows, the status line can be configured with PowerShell or with Git Bash.